**Retiring an organization's Plugin while keeping a way back**

Suppose a Claude Enterprise organization wants to stop using one of its own Plugins but may want it again later. The Claude API's Delete Plugin call is the wrong tool, since it erases the Plugin and all its versions permanently. Two steps give a reversible result. Remove or change any group settings, because for a group's members they take precedence over the organization-wide one. Also switch the Plugin's organization-wide installation setting to `not_available`.